**Two MCP task reports: tracking stopped and task unknown**

In a Claude Code cloud session or claude.ai chat, Claude can report two kinds of lost contact with an MCP task, a tool call that a Model Context Protocol server runs as a long job. If tracking stopped after failed status checks, the job can still be running. Ask Claude to check again, and if nothing comes back, to find the outcome through the server's other tools. If the server no longer knows the task, the result may be lost. Have Claude look up the outcome with those other tools before you rerun the job.